**Q: My Claude Managed Agents client waits for the session to go idle, reads the pending ids, and then sends tool approvals. Sometimes that takes ages. What am I doing wrong?**

The idle event is the wrong trigger. In the Managed Agents beta, a `session.status_idle` event can list the id in its `stop_reason.event_ids` field, but that event can come much later, or never. Watch the tool-use events themselves: `agent.tool_use`, `agent.mcp_tool_use` and `agent.custom_tool_use`. When one arrives with `evaluated_permission` set to `ask`, answer as soon as it arrives. Send a `user.tool_confirmation` event to `POST /v1/sessions/{session_id}/events` on the Claude API, with `tool_use_id` set to that event's id and `result` set to `"allow"` or `"deny"`.